**The `admin_connector_request_resolved` activity**

`admin_connector_request_resolved` appears in the Compliance API's Activity Feed when a member request for a connector is decided in a Claude Enterprise organization. If an Enterprise Admin API key approves the request through the beta Connectors API, `decision` is `approved`. If a key or an owner denies it, `decision` is `dismissed`. The `resolved_count` field is the number of waiting members that the decision answered.